Priya runs a small bakery and uses Claude on her Android phone to draft supplier emails between batches. Her business partner mentions something new in the app, but when Priya opens Claude for Android, she can't find it. She closes and reopens the app twice, and nothing changes.

One explanation is worth checking: when the latest features aren't showing in Claude for Android, the mobile app may need to be updated manually. It is a possible cause rather than a certain one, but the check is short. Priya opens the Google Play Store app, taps the profile icon at the top right, and chooses "Manage apps & device." Under Updates available, she taps "See details," and then she taps "Update" next to Claude for Android.